**Q: Okay, I've finished setting up the Workday Developer Agent plugin in Claude Code. Can I just open my project and ask for changes in plain English?**

Yes. Open a Workday Extend project in your IDE, either VS Code or Cursor, and ask Claude for the change you want. The plugin's marketplace listing suggests three prompts to try:

- "Scaffold a new page in my Extend app"
- "Add a business object"
- "Fix this WQL query"

Claude hands requests to create, scaffold, edit or fix an Extend app to the Workday Developer Agent, Workday's agent for Extend development, which carries out the file work.